Scripts that Claude runs in a Claude for M365 task pane may have an extra protection active, and the Office add-in reports its state to an organization's own OpenTelemetry collector. The state reads `on` when the protection was active and `off` when it was not, and administrators do not have to act on `off`. Turns in a task pane that has not yet run any script carry no value. The attribute is `sandbox.function_freeze`, on the turn's root span, `agent.query`.